**Worked example: customizing an embedded Zoom meeting**

A developer embedding a meeting with Zoom Meeting SDK Web Component View wants a short meeting information list, resizable video, an extra toolbar button and a green active speaker indicator. All four changes go into `customize`, the object of UI customization options accepted by `client.init()`. It is one of three customization options; the others are the strings `webEndpoint` (`'www.zoomgov.com'` for ZFG) and `assetPath` (a custom path for AV libraries), and this example needs neither.

```javascript
await client.init({
  zoomAppRoot: element,
  customize: {
    meetingInfo: ['topic', 'host', 'participant'],
    video: {
      isResizable: true,
      viewSizes: {
        default: { width: 1000, height: 600 },
        ribbon: { width: 300, height: 700 }
      },
      popper: { disableDraggable: false }
    },
    toolbar: {
      buttons: [
        {
          text: 'Custom Button',
          className: 'custom-btn',
          onClick: () => {
            console.log('Custom button clicked');
          }
        }
      ]
    },
    activeSpaker: { strokeColor: '#00FF00' }
  }
});
```

**Meeting information.** The `meetingInfo` array selects what is displayed. This developer lists three values. The example in the Zoom plugin's Component View skill (in Anthropic's `knowledge-work-plugins` repository) lists nine: `'topic'`, `'host'`, `'mn'`, `'pwd'`, `'telPwd'`, `'invite'`, `'participant'`, `'dc'` and `'enctype'`.

**Video.** Under `video`, `isResizable` is set to `true`, `viewSizes` gives a `width` and `height` for the `default` view and for the `ribbon` view, and `popper.disableDraggable` is `false`.

**Toolbar.** Each entry in `toolbar.buttons` defines one custom button through its `text`, its `className` and its `onClick` handler.

**Active speaker.** `strokeColor` sets the color of the indicator. The skill spells the enclosing key `activeSpaker`, without the "e" in "speak", and the code above keeps that spelling.